**I'm new to this. I called `tool_runner(...)` in the Anthropic Python SDK and got back some object instead of Claude's answer. What am I supposed to do with it?**

Loop over it. The object returned by the beta method `client.beta.messages.tool_runner(...)` is an iterable runner. Writing `for message in runner:` drives the agentic tool-use loop, the repeated turns in which Claude calls your tools and continues from their results, and it yields one Claude message per turn. The Claude Cookbook tutorial on automatic context compaction (November 24, 2025) counts turns this way. Here `client` is an `anthropic.Anthropic()` instance, `tools` is your list of `@beta_tool` functions, and `messages` is your starting conversation:

```python
runner = client.beta.messages.tool_runner(
    model="claude-sonnet-4-6",
    max_tokens=4096,
    tools=tools,
    messages=messages,
)

turn_count = 0
for message in runner:
    turn_count += 1
```